**Q: I run the same TRES Finance ledger export regularly. Should I give each run a different name?**

Yes. The tres-report-create skill, from the TRES Finance plugin for Claude Code, advises making the `exportName` (the name passed when the export is triggered) unique per run, for example by appending the date or a timestamp. After each trigger the skill confirms that the report was created by querying `report` with that exact name. A reused name can make the lookup match an older report with the same name instead of the new row. Since a malformed trigger can return `200` while creating nothing, an old row could then be mistaken for proof that the new run worked.